A sewing-pattern shop is trialing Claude through every AWS route before committing to one. Its developer would like a single way to prove identity across the whole trial and hopes that the Amazon Bedrock API key created on day one can be pasted everywhere.

That key is the key option for two of the three routes. `bedrock-mantle` and `bedrock-runtime`, the two Amazon Bedrock offerings, take an Amazon Bedrock API key. Claude Platform on AWS, the Anthropic-operated offering, takes a different one: a Claude Platform on AWS API key.

The method common to all three is AWS IAM with SigV4, the AWS scheme for signing requests. It works on Claude Platform on AWS and on both Bedrock offerings. The developer therefore has two workable plans: authenticate with IAM (SigV4) across the trial, or keep two keys and send each one to the offering that it belongs to.